**Q: I want to plan my way through "AI Fluency for pK-12 Train the Trainer" on Claude Academy. What are the lessons, and which comes first?**

The Claude Academy course "AI Fluency for pK-12 Train the Trainer" runs through four lessons in this order:

1. "Introduction: From learner to trainer"
2. "How to use the kit"
3. "Deck and facilitator guide"
4. "Learner workbook"

Start with "Introduction: From learner to trainer". "How to use the kit" follows it and comes directly before "Deck and facilitator guide". The last lesson is "Learner workbook", which is the next lesson after "Deck and facilitator guide". Once you have been through "Learner workbook", no lessons remain, and the course outline ends with "Course complete".